**So the Java client for Claude only retries server-side 5xx errors, and anything in the 400s fails straight away, right?**

Three 4xx statuses are retried too. The Anthropic Java SDK automatically retries these error types:

* Connection errors and timeouts
* 408 Request Timeout
* 409 Conflict
* 429 Too Many Requests
* 5xx server errors

One exception applies to the whole status-based rule. When a response carries an `x-should-retry` header, set to `true` or `false`, the SDK follows the header and not the status code. A 5xx response with `x-should-retry: false` is therefore not retried. By default, the SDK makes up to two retries, for three attempts in total.